Not all data sent through the Anthropic API follows the usual schedule, in which inputs and outputs are automatically deleted within 30 days of being received or generated. One exception covers services that keep data for longer and leave that retention in the customer's hands. When a customer uses such a service, the standard deletion timeframe does not apply. Anthropic's example of a service with this customer-controlled, longer retention is the Files API.